**Limits of deleting a session in self-hosted Claude Managed Agents**

Deleting a session takes the session and its history out of your self-hosted Claude Managed Agents database. These items are unaffected:

* Copies in database backups
* Exported logs and traces
* Whatever the agent wrote to a memory store
* The server's records of model replies, kept for 45 days by default, which hold IDs and no conversation content

On Kubernetes, the session's `/workspace` volume can also stay in place.